**`project_ids[]` and the November 24, 2026 date for task runs**

`project_ids[]`, on the Claude Compliance API remote session list (Claude Enterprise, new projects experience only), returns scheduled task runs that take place in the project conversation or a thread. Runs with a session of their own can be returned too, provided they started on or after November 24, 2026. Without the filter, the list leaves out runs of the project's Claude Code scheduled tasks that have their own session.